The `test` command (`commands/test.md`) belongs to `code-quality`, the standard example plugin in plugin-dev's plugin-structure skill in the anthropics/claude-plugins-official repository. It tells Claude to identify the test framework (Jest, pytest, RSpec, etc.), run all tests, generate a coverage report and identify untested code. After the tests complete, Claude is to offer three follow-ups: fixing failing tests, generating tests for untested code using the plugin's `test-generator` agent, and updating documentation based on test changes.